# Worked example: what one analyst's Claude for Government Web import does and doesn't recover

**Situation.** Dana, an analyst, used Claude for Government Web before it was retired and her agency moved to Claude Desktop connected to Claude for Government. In the web app she had her own conversations and a project of her own, and she also added two spreadsheets to a project that belonged to her colleague Luis. She leaves the agency at the end of the month and has not yet brought anything over.

**Step 1: Act before the departure date.** The Claude for Government Web import can be run only by the user whose data it copies, and it requires signing in with a work account. Her administrator cannot do it for her, so he asks Dana to import now, while she is still at the agency.

**Step 2: Run the import.** Dana confirms that Claude Desktop is up to date, chooses **Sign in with your organization**, and starts the import, which copies a user's own conversations and projects.

**Step 3: Look for gaps.** The two spreadsheets are not in her import. This is expected: files that a user added to a colleague's project are left out. They are one example of omitted data and not necessarily the only one.

**What the administrator concludes.** Dana's imported history is useful working material, but it is not a complete record of her web app data. The import and formal records follow separate paths: any legal hold or records request that covers Claude for Government Web is raised with the agency's Anthropic representative.